**Fable, Opus and Sonnet: the specialist, the expert and the generalist**

Lydia Hallie of the Claude Code team compares Claude's models to people in her July 7, 2026 article. Fable is a specialist who has seen problems almost no one else has, Opus is the expert, and Sonnet is a really good generalist. The effort level decides how much time any of them spends on the task. None is universally better: "The model setting is roughly how capable; the effort setting is roughly how thorough." Most real tasks, she says, need some of both.